**Deciding where the work-account login opens**

Hyun-woo is setting up work-account sign-in to his newsroom's LLM gateway. Reporters should log in through their normal web browser, and the identity provider's registration form asks him for a return address.

In Claude Desktop on third-party (3P), `inferenceGatewayOidcAuthFlow` (since version 1.25927.0) sets how the identity provider sign-in runs. It accepts `browser`, the system browser and the default, or `broker`, the OS Microsoft Entra broker. For `browser`, he registers this redirect URI with the identity provider:

```
http://127.0.0.1:<port>/callback
```

With Entra, the URI to register is `http://127.0.0.1/callback`.

The key is deprecated. Once every desktop in the fleet is on a release that reads them, Hyun-woo should use `inferenceIdpAuthFlow` together with `inferenceIdpOidc`. The original key keeps working, and no end date has been set.